**The MCP Gateway configuration**

In MCP Tunnels, a private beta feature that links Claude to MCP servers inside a private network, the MCP Gateway is the Anthropic-provided component that terminates the inner TLS layer, validates upstream IP addresses and routes requests. An upstream is a server that the gateway forwards requests to. The gateway reads its settings from YAML. Docker Compose users write that file themselves as `config/mcp-gateway.yaml`. Helm users place the same fields under `gateway.config.*` in their values file, and the chart manages `listen_addr`, `tls` and `tunnel_domain` for them.

Four fields are required: `listen_addr` (the address and port to listen on), `tls.cert_file`, `tls.key_file`, and `routes`, which maps a hostname or prefix to an upstream URL.

The remaining fields are optional:

| Field | Purpose | Default |
|---|---|---|
| `log_level` | `debug`, `info`, `warn` or `error` | `info` |
| `shutdown_timeout` | Wait for in-flight requests during graceful shutdown | `30s` |
| `tunnel_domain` | Base domain for prefix route resolution | None |
| `upstream.allowed_ips` | CIDR ranges the gateway may connect to | RFC 1918 private ranges |
| `upstream.disable_ip_validation` | Turns IP validation off entirely | `false` |
| `upstream.tls.ca_file` | CA bundle for validating upstream TLS | None |
| `upstream.tls.include_system_cas` | Trusts the system CA bundle for upstream TLS | `false` |

One condition changes what counts as optional. As soon as a route uses an `https://` URL, at least one of `upstream.tls.ca_file` or `upstream.tls.include_system_cas` must be set, since by default the gateway has no CA bundle and does not trust the system one.

A Compose file with a single plain HTTP route looks like this:

```yaml
listen_addr: ":8080"
tunnel_domain: abcd1234.tunnel.anthropic.com
tls:
  cert_file: /data/tls.crt
  key_file: /data/tls.key
routes:
  docs: http://docs-mcp.internal:8080
upstream:
  allowed_ips:
    - 10.0.0.0/8
```